Working under a personal identity in the `ant` CLI, against a self-hosted Claude Managed Agents server, depends on a saved profile called `cma-server`. A developer gets it by way of the identity provider's sign-in page, which opens in a browser, and the profile is written after that. The command that launches the page and saves the profile is `cma-server-admin login`. One step follows it: exporting `ANTHROPIC_BASE_URL`, without which `ant` can send a request to `api.anthropic.com`.